**Q: Which failures should my error handling expect when it lists credentials on a Claude Tag Bundle?**

Plan for four endpoint-specific errors plus the general ones. The Claude API's beta List Bundle Credentials endpoint (`GET /v1/organizations/claude_tag/bundles/{bundle_id}/credentials`) can respond with these codes, all under HTTP status 403:

- `api_key_scope_missing`
- `claude_tag_writes_not_enabled`
- `compliance_configuration_restricted`
- `organization_level_scoped_api_key_required`

Each one appears as the value of `error.details.error_code` in the response body. These four aren't the only possible failures, because any method can also return the API's general HTTP errors. Give your handler a fallback branch for responses that match none of the four codes.